**I've always assumed an extraction model will fill a gap with something plausible when the PDF doesn't have the answer. Did that happen in the cookbook's Apple earnings example?**

Not in the Q3 FY2023 extraction. In the sample output of the Claude Cookbook recipe "Using Haiku as a sub-agent", the Claude Haiku 5.5 sub-agent (a model call that extracts information from one earnings PDF) wrote "Not reported in this document" where Apple's statement lacked the content.

The phrase appears in two places. One is under "Key Contributors to Changes in Net Sales", and the other is under "Forward-Looking Commentary, Product Launches, or Guidance". Each time, the model followed it with an explanation that the pages contained no Management's Discussion and Analysis (MD&A) commentary. This describes what Claude Haiku 5.5 did in that sample run for that quarter.